**Q: We're repointing our Anthropic Terraform setup at our new organization. My lead says the provider always blocks anything risky there, so we can skip reviewing the plan. True?**

Your lead is overestimating the safeguard. After you switch organizations, the Anthropic Terraform provider can stop with `Resource belongs to another organization`, but you can't count on that error as guaranteed protection. The plan may instead propose creating a resource again. Apply that plan, and the original resource is left outside Terraform, no longer managed by your configuration.

Read the plan before applying, and look for create actions on resources that you already built in the old organization. Each of those marks an original that Terraform would lose track of once you apply.